A developer at a real-estate listings site downloads the same blocks of hashes every time her Access Transparency checker runs. She would like to keep local copies but worries about stale data.

The transparency log (beta, for eligible Access Transparency customers) signals what is safe to keep through headers on its tiles, the hash blocks at `GET /v1/compliance/transparency_log/tile/{level}/{index}` in the Compliance API.

A full tile never changes and arrives with:

`Cache-Control: private, max-age=604800, immutable`

A partial tile, addressed with the suffix `.p/{width}`, has not filled yet and gets superseded as the tree grows. It arrives with:

`Cache-Control: private, no-store`

By honoring these headers, her checker reuses full tiles from a private cache and fetches partial ones whenever it needs them.